**Q: What order does the inventory-planner buy list come in?**

In Anthropic's small-business plugin, the inventory-planner skill opens its buy list, the report of what to reorder, with two figures: the total dollar amount and the count of items about to stock out. Four groups follow in a set sequence. "Order now" comes first and holds items whose remaining cover is within the vendor's lead time plus a safety buffer. "Order soon" is next, for items that are comfortable but due on the next cycle. Slow movers come third, and the list ends with anything that has too little sales history to judge.